**Q: To compare costs across Claude models, I estimate tokens once from my prompt's length and multiply by each model's rate. Same text, same token count, right?**

No. The tokenizer is the part of a model that splits text into tokens, the pieces you are billed for, and not every Claude model uses the same one. The same text can therefore come to a different number of tokens on different models. For instance, Claude Sonnet 5 and Claude Opus 5 use a newer tokenizer than Claude Haiku 4.5 does. Instead of estimating from the text, read the exact billed counts for each model from the `usage` block in its Messages API response, which looks like this:

```json
"usage": {
  "input_tokens": 780,
  "output_tokens": 41
}
```